**Writing machine-wide Claude Desktop policies on Windows**

Boolean and integer policies for Claude Desktop are both stored on Windows with the DWord type, so a number such as 72 and an off value such as 0 are written the same way. To make them apply to the whole machine, an administrator on a Team or Enterprise plan needs a registry key to hold them, created before any value is set. That key is `HKLM:\SOFTWARE\Policies\Claude`:

```powershell
New-Item -Path "HKLM:\SOFTWARE\Policies\Claude" -Force
Set-ItemProperty -Path "HKLM:\SOFTWARE\Policies\Claude" -Name "autoUpdaterEnforcementHours" -Value 72 -Type DWord
Set-ItemProperty -Path "HKLM:\SOFTWARE\Policies\Claude" -Name "disableAutoUpdates" -Value 0 -Type DWord
```